An agency builds booking assistants for hotel chains and gives every chain its own Google Cloud project. Requests go to Claude Models on Google Cloud (Google managed), and the agency wants each one tagged with the chain that it serves. Its rollout plan assumes it can keep connecting new projects to its Anthropic organization indefinitely.

The tagging is done with user profiles, whose IDs attribute a request to an end customer. Every project that sends these IDs must first be linked to the organization that creates the profiles. The Verification Portal, where an account or project already linked elsewhere is also refused, caps how many can be linked. The cap covers Google Cloud projects as well as AWS accounts used with Amazon Bedrock. An agency that needs more links than the portal allows contacts its Anthropic account team, so the rollout plan should include that step.